**Does it matter where I give Claude Tag a task? I'd rather take it somewhere quiet so I don't clutter the project channel.**

It matters, and the recommended habit is to keep the work in the channel it belongs to. There are two reasons. One is your colleagues: when the work stays in that channel, they can see it, correct it and continue it. The other is what Claude learns. Claude Tag keeps notes about how a channel works, and everyone's saved corrections add to them, so what it learns in the project channel helps everyone there. For a task that belongs to the project, ask Claude Tag in the project channel.